A marketing analyst has enabled several writing skills on her claude.ai account. When she signs in to Claude Code in the terminal with the same account to work on scripts, those skills arrive too. She wants her terminal sessions to stop fetching them.

The Boolean setting `syncClaudeAiSkills` controls this download. It is unset by default, so terminal sessions signed in with a claude.ai account sync the skills enabled for that account, and `true` is the same as unset. She can add this to `~/.claude/settings.json`:

```json
{
  "syncClaudeAiSkills": false
}
```

With `false`, Claude Code stops downloading synced skills and can move the ones already downloaded to a `.trash/` folder. The key works in user, local or managed settings and in files passed with `--settings`.